A developer for a real estate agency's booking app asks what should happen when a customer taps "book viewing call" twice, or taps it while Zoom requests have been failing repeatedly.

The `createMeetingCommand` TypeScript example in the Zoom plugin's distributed meeting reference (anthropics/knowledge-work-plugins) makes two checks before calling Zoom. It first returns any cached result stored under the caller's idempotency key. Then it asks the circuit breaker, which blocks calls after repeated failures. If the call is disallowed, the function enters degraded mode and queues the command for delayed processing:

```ts
const cached = await deps.idempotency.get(input.idempotencyKey);
if (cached) return cached;

if (!deps.breaker.canCall()) {
  // degraded mode: queue command for delayed processing
  await deps.queue.publish('meeting.create.delayed', input);
  return { accepted: true, mode: 'degraded_queued' };
}
```

The caller therefore receives `{ accepted: true, mode: 'degraded_queued' }` instead of a created meeting, while the command waits on `meeting.create.delayed`.